Reviewers at a hotel-booking startup rate chatbot replies from one to five stars. To feed those ratings into the eval report, an engineer has been doubling each one so that it looks like a mark out of ten.

The doubling is unnecessary in Claude's hillclimb eval report. A `Metric` in the hillclimb/v2 `state.json` describes one graded quality, and its optional `scale` field states the upper bound of the raw score range. Without it, the bound is 1 for `binary` metrics and 10 for `float` and `judge` metrics. Any other range, such as 5 or 100, has to be set explicitly.

```json
"metrics": [
  { "id": "stars", "kind": "float", "scale": 5 },
  { "id": "coverage", "kind": "float", "scale": 100 },
  { "id": "booked", "kind": "binary" }
]
```

With `scale` set to 5, the star ratings go in raw. The `booked` metric needs no `scale`, since the default of 1 fits it.